**I've profiled where our Claude API tokens go and I'm itching to open a PR. Is there a step in between?**

There is: sizing. For every lever the token profile makes applicable, work out roughly how much it could save before you change any code. Those sizes let you order a shortlist. Drop levers your platform doesn't support first. The other rule concerns presentation: an estimate must never look like a measurement in the report. Figures from usage and cost reports appear as dollar ranges labeled `measured`, figures based on app-side `usage` logs or a reported bill appear as a percentage of that bill, and a code-only read yields relative buckets such as "largest / medium / small".